Always placing a human on the receiving end of security signals compares poorly, in one founder's view, with a pattern he considered very scalable and high in fidelity. Under it, security teams create the signals relevant to them and Claude serves as the first line of defense, judging the overall level of risk. The argument came from Jack Naglieri of Panther, a cloud security monitoring company whose more sophisticated analysis relied on Claude 3.5 Sonnet, in an Anthropic case study.